**Q: A teammate told me that since some recent update, Claude Code listens for events from MCP servers automatically, on every plan. Is that right?**

Not quite. Claude Code 2.1.349 did add subscribing to events from MCP servers, but it arrived with two limits. It shipped as an opt-in beta, so it was not turned on automatically. It was also offered on three plans: Pro, Max and Ultra. Anthropic's changelog points readers to the MCP page of the Claude Code documentation, https://code.claude.com/docs/en/mcp, and asks for feedback through the issue tracker at https://github.com/anthropics/claude-code/issues.